**Is there any way to hot-reload GitHub repo skills in a live Claude Managed Agents session? I tried pushing a commit and thought about attaching a fresh repo instead.**

Neither approach brings in skills. On cloud sandboxes, the platform scans a mounted repository's root `.claude/skills` directory a single time, when the session starts, using the repository state checked out at that moment. Commits pushed while the session runs aren't picked up, even though the repository is already mounted. Your fallback fails for the same reason: a repository added to a running session isn't scanned. To give the agent new or updated skills, push your changes and then start a new session with the repository mounted as a `github_repository` resource from the beginning.